**Q: My understanding is that proposed-rule items are kept apart from real compliance gaps in the gap-surfacer status report. True?**

True. The gap-surfacer skill in the regulatory-legal plugin of Anthropic's claude-for-legal repository says that an entry with `gap_type` `watch` (a forward-looking item not yet final) or `comment-decision` (a pending choice about filing a comment) is not a compliance gap. It is a tracking artifact for pre-rule items produced by the watch skill and the comments skill.

Claude is told to surface these entries in their own bucket of the status report. The aim is that counsel "reading at 7am" can tell at a glance which items are "fix this before a regulator notices" and which are "keep an eye on this."